Claude Code is one of two products that Anthropic made available in public beta in Claude for Government Desktop on July 7, 2026, the other being Claude Cowork. Anthropic describes its role for government as software work: according to the company, public sector teams can use Claude Code to build and modernize the software systems that underpin public services.